**asset-comps: when the Research phase stops**

The Research phase of the asset-comps skill, in Anthropic's anthropics/life-sciences repository, has a stopping condition with four coverage parts. The subject asset (the asset being compared) must have its efficacy, safety, and dosing and route researched, or those data confirmed not public. Level 1 competitors must be 100% researched with efficacy/safety data, or those data confirmed not public. At least 90% of Level 2 competitors must be researched. Level 3–4 competitors must be at least identified with a mechanism.